**"Webhook Never Arrives" in the Zoom plugin's RTMS Bot guide**

"Webhook Never Arrives" is a troubleshooting entry in the RTMS (Real-Time Media Streams) Bot guide of the partner-built Zoom plugin, kept in Anthropic's knowledge-work-plugins repository. Its symptom is that `waitForRTMSWebhook()` times out. The guide's example bot makes that call while waiting for the `meeting.rtms_started` webhook:

```javascript
const rtmsInfo = await waitForRTMSWebhook(MEETING_UUID);
```

Two checks come first. The webhook endpoint should be HTTPS and publicly accessible, and `meeting.rtms_started` should be enabled under Event Subscriptions in Zoom Marketplace.